**A key that might still work after a revocation attempt**

Suppose a script tries to shut off a Claude API key permanently and receives an HTTP status in the 5xx range. That key can't be treated as disabled yet, because it may still be usable. The script should repeat the call. This retry rule belongs to Revoke API Key, the beta organization endpoint at `POST /v1/organizations/api_keys/{api_key_id}/revoke`, whose successful use sets the key's `status` to `archived`.